Cache bypass is the web fetch option on the Claude API that fetches fresh content in place of a cached copy. The tool caches results to improve performance and reduce redundant requests, so returned content might not match the latest version at the URL. That caching is managed automatically and may change over time for different content types and usage patterns. The bypass requires `web_fetch_20260309` or later and increases latency.

```json
{
  "type": "web_fetch_20260309",
  "name": "web_fetch",
  "use_cache": false
}
```

Microsoft Foundry deployments hosted on Azure support only `web_fetch_20250910`, which has no cache bypass.